Seeing the student's view is the aim of the last step in authoring a practice-area guide for Anthropic's legal-clinic plugin. A supervising attorney who has chosen a pedagogy posture (assist, guide or teach) can try the drafting command `/legal-clinic:draft` with that setting in effect. The test run is offered after the guide file is written, as the final step of `/legal-clinic:build-guide`.